**Q: I linked a customer with Claude Linked billing but got no refresh token. I assume I now have to unlink them and start over?**

An unlink isn't needed. In Linked billing (Claude Platform OAuth beta), a refresh token, which you trade for new access tokens, is issued when two conditions hold: **Offline access** is turned on for your app, and the customer approved `billing:attribution offline_access`. Check the app setting first. If the customer approved without `offline_access`, have them approve again with it included. That second approval gives you a refresh token and replaces their connection, the record that ties their Claude organization to one of your user profiles, without an unlink step.